The `exam-forecast` skill in the law-student plugin, part of Anthropic's claude-for-legal repository, is built for class-specific finals: it studies one professor's past exams to weight study time for that course. It describes itself as irrelevant to bar prep. Bar preparation falls to a different skill, bar-prep-questions, and the exam-forecast skill notes that bar prep has its own forecast model.